**Adding Anthropic's AWS package to a Go file that already imports `github.com/aws/aws-sdk-go-v2/aws` gives me two packages called `aws`. What's the usual fix?**

Give Anthropic's package an import alias. The Anthropic Go SDK's package for Claude Platform on AWS is imported as `anthropicaws`, which avoids the name collision with `github.com/aws/aws-sdk-go-v2/aws` when a file needs both:

```go
import (
	anthropicaws "github.com/anthropics/anthropic-sdk-go/v2/aws"
	"github.com/aws/aws-sdk-go-v2/aws"
)
```

After that, `aws` still refers to the AWS package, and Anthropic's names get the new prefix: `anthropicaws.NewClient(ctx, cfg)` constructs the client from an `anthropicaws.ClientConfig` value. Claude Platform on AWS support in the Go SDK is available in beta.